**If I give `anthropic.NewClient` conflicting credentials in Go, how would I find out? There's no `err` to check.**

You find out at request time. `NewClient` returns no error, so in the Anthropic Go SDK v2 every request from that client fails with it. The conflict arises when you pass two of `option.WithAPIKey`, `option.WithAuthToken`, `option.WithConfig`, `option.WithProfile` and `option.WithFederationTokenProvider`:

```go
// Every request from this client fails
client := anthropic.NewClient(
	option.WithAPIKey(apiKey),
	option.WithProfile("work"),
)
```

There's also a less visible route. `NewClient` already applies `anthropic.DefaultClientOptions()`, and if you pass its result as well, the credential it finds in the environment counts as one you passed. Leave that call out and supply one credential option.